**After a rollback, my server logs `sealed under a different encryption key`. What does it want?**

*I rolled back self-hosted Claude Managed Agents and the old server now complains about this. I rotated keys at some point, if that matters.*

It does matter. During a rollback or a restore, this message means that the old server needs the keys from your encryption key rotation. Supply them and start the server again.

On Kubernetes, the keys go in the `cma-server-keys` Secret. On Docker Compose, they go in the old release's `.env` file. The two variables are `CMA_STORE__CREDENTIALS_ENCRYPTION_KEY`, which takes your newest key, and `CMA_STORE__CREDENTIALS_ENCRYPTION_KEYS_RETIRING`. The second takes the new release's value, if there is one, for a redeploy, or the key in use at backup time for a restore.